A developer who starts Claude Code deep inside a monorepo does not lose the repository's top-level instructions. From the starting folder, Claude Code climbs the directory tree on its own and picks up each CLAUDE.md file it passes, including the one at the root. Because of this, and because scoping Claude to the code relevant to the task gives the best results, Anthropic's article "How Claude Code works in large codebases" advises initializing in the relevant subdirectory instead of at the repo root.